Six tool names appear on one gene expression plugin's page in the Claude marketplace. Three begin with "get": `get_analysis_results`, `get_saved_analysis_report` and `get_counts_data_url`. The remaining three are `resolve_sample_metadata`, `analyze_gene_expression` and `annotate_genes`. Together they make up the tool set of Synthesize Bio, the plugin that lets Claude generate and analyze expression data from a "virtual human."